**Matching Compliance API activities to events in a SIEM**

*We're piping the Claude Activity Feed into Splunk. Which fields line up with logs we already have?*

Each `Activity` object from the Claude Compliance API carries fields that join against a security information and event management (SIEM) system such as Splunk, Datadog, Microsoft Sentinel, or Cribl:

| Field | Join against |
| --- | --- |
| `actor.user_id` | The stable user identifier in your identity provider |
| `actor.email_address` | Directory email, when no stable ID is available |
| `actor.ip_address` | Network, VPN, and endpoint logs |
| `actor.user_agent` | Endpoint and device inventory, plus the client app behind the request |
| `created_at` | Any source, by time window |

The actor fields aren't present for every actor type, so look at `actor.type` before reading them.